`AssumeConsole` can reach a principal on Claude Platform on AWS by three routes. `AnthropicFullAccess` includes it through `aws-external-anthropic:*`. `AnthropicLimitedAccess` allows it, but only under a condition. A custom IAM policy can grant `aws-external-anthropic:AssumeConsole` directly. The action is what lets a principal open the Claude Console, and a role limited to one workspace should not have it.